# How to give Claude Tag what it needs in a multi-workspace Slack channel

Use these steps when Claude Tag (Claude in Slack) answers in a channel after posting a notice that starts "This channel is open to more than one Slack workspace", and the answers lack the channel's repositories, connectors or instructions.

1. **Understand what applies.** When the channel is shared across Slack workspaces that all belong to your Claude organization, Claude is limited to the access and settings on your **Slack** page, the level that applies in every workspace. Anything added lower down is left out: bundles, access, instructions and memory on a workspace or on this channel have no effect there.

2. **Check which workspaces share the channel.** The same notice appears in a channel shared with an unpaired workspace, meaning a Slack workspace that isn't paired to any Claude organization. People from that workspace may be able to use Claude under your organization.

3. **Choose a route.**
   - To use a channel's own configuration, work in a channel that belongs to a single workspace. Requests there use that channel's repositories, connectors and instructions, and the notice doesn't appear.
   - To keep working in the shared channel, add what it needs on the **Slack** page. What is set on that page applies in every workspace, not only in this channel.

4. **Ask the right person to change the defaults.** A Claude organization owner can change them in Claude Tag settings at `claude.ai/admin-settings/claude-tag`. Open the **Channels** tab under **Claude's access** and select **Slack**.